**When a second attempt on Azure is worthwhile**

Ikenna's quarry company uses Claude only for internal safety briefings. Its Azure subscription passed the access check but wasn't connected, and he wants to know if another go makes sense.

In Claude Platform's Verification Portal, two messages can justify linking again, provided that your own customers don't use Claude through your product:

- "No Claude usage found in Microsoft Foundry for this subscription": confirm that Claude is used in this subscription. If no Claude model is deployed there, deploy one and link again. If one is deployed, contact the account team.
- "Claude usage in this subscription is already linked somewhere else": link once more, and contact the account team if the message repeats.

Either way, Ikenna leaves the Azure setup untouched, since access was verified.